# Adding Agent Skills Support to an Agent: An Overview

Agent Skills is an open standard in which each skill is a directory containing a `SKILL.md` file. A developer who wants an AI agent or development tool to use skills takes on a lifecycle of four jobs: discovering which skills exist, telling the model about them, loading their content into the model's context, and keeping that content effective over time. The work presumes familiarity with the Agent Skills specification, which defines the `SKILL.md` file format, its frontmatter fields and the directory conventions.

An agent's architecture does not change the core of the integration. The implementation details do vary, and they depend on two questions: where the skills live, and how the model gets access to their content. A developer follows the path that fits their own agent and has no need to support every scenario.

All skills-compatible agents share one loading strategy, known as progressive disclosure. It has three tiers. The first is the catalog, which tells the model what skills are available. The second is the instructions, the body of a skill's `SKILL.md`. The third is the resources, the supporting files that a skill's instructions point to. Each tier is loaded later than the one before it.

The purpose of the tiers is to keep the base context small while specialized knowledge stays available on demand. If 20 skills are installed, the agent does not spend tokens on 20 complete instruction sets at the outset. It pays the cost of full instructions only for the skills that a given conversation actually uses.